**Project plan: building an Agent Skill for sales analysis**

*Deliverable:* an Agent Skill, meaning a `SKILL.md` file of instructions that Claude reads for relevant tasks. *Roles:* Claude A is the Claude instance that helps write the Skill, and Claude B is a fresh instance that runs with it loaded.

**Milestone 1: evidence.** Run Claude without a Skill on representative tasks and document the specific failures or missing context. Build three scenarios that test those gaps, then measure Claude's performance without the Skill as the baseline. This milestone precedes any extensive writing so that the Skill addresses real problems instead of anticipated requirements that might never appear.

**Milestone 2: first draft (creation steps 1 to 3 of 7).** Complete a task with Claude A and no Skill, identify the reusable pattern, and ask Claude A to create the Skill. Limit the scope to just enough content to address the gaps and pass the evaluations.

**Milestone 3: two editing passes (steps 4 and 5).** The first pass targets conciseness and removes explanations Claude does not need, such as a definition of win rate. The second targets information architecture, meaning where content lives. The table schema can move to a separate reference file, since more tables might be added later.

**Milestone 4: trial and revision (steps 6 and 7).** Test the Skill on similar tasks with Claude B, then iterate based on what you observe. Run the evaluations and compare the results against the baseline from Milestone 1 before refining further.